**Three needs, three sources of tools for a bike-repair shop**

The owner of a bike-repair chain asks for an assistant that tidies parts spreadsheets, books repairs through the shop's own backend, and uses a supplier's service that is exposed as an MCP server. Claude Managed Agents, a beta feature, has a separate route for each need.

For the spreadsheets, the built-in tools fit: Claude uses them autonomously within a session once `agent_toolset_20260401` is in the agent configuration. Booking belongs in a custom, user-defined tool. The shop's application runs that tool separately and returns the result to Claude, which uses it to continue the task. The supplier's tools should not be rebuilt as custom tools, because tools from an MCP server reach the agent through the MCP connector.